A small team maintains a Java backend for a recipe-publishing site, where cookbook authors send in PDF manuscripts for Claude to read. One developer wants to upload each manuscript once and point to it from messages, but she remembers that this capability needed an opt-in header and wonders whether that still holds.

It does not. The Claude Files API, which stores an uploaded file and returns an ID that messages can reference, is out of beta. In the Anthropic Java SDK it is reached through `client.files()`, and no beta header is sent. The one condition is the SDK version: this needs Java SDK 2.56.0 or later. If the project is pinned to an older release, she upgrades to at least 2.56.0 first. After that, uploads go through `client.files().upload(...)`, and the resulting file ID is used in her messages to Claude.